**Design note: whose access does Salesforce in Claude use?**

Salesforce in Claude, a plugin in beta on paid Claude plans for organizations that Salesforce approves, separates the organization's connection from each person's identity.

At the organization level, a Claude Primary Owner or Owner configures the Salesforce connector. The plugin ships with both the Salesforce and Slack connectors, which is why the two services need no separate connecting. Personal sign-in still happens. Once the connector is configured, every member logs in to Salesforce with their own account on first use of the plugin.

That sign-in determines what Claude can read. Claude acts as the individual user's Salesforce account, so its view is limited to whatever that user's existing Salesforce permissions allow. Consider two sellers in one company whose permissions cover different accounts. When each asks Claude about their pipeline, Claude sees only the records that the person asking could already see in Salesforce. Installing the plugin does not widen that view.

Writes have an additional check. By default, Claude proposes a change and waits for the user's approval before writing it to Salesforce, and it does this for each change.

Personalization is also per person. A setup skill included in the plugin runs the first time a user opens it, learns the user's role and book of business (the accounts that they are responsible for), and adjusts the plugin's sales skills to fit.